**In-line async elicitation in MCP SDKs**

In-line async elicitation is the style that many Model Context Protocol (MCP) SDKs supported when proposal SEP-2322 was written (created 2026-02-03). Elicitation is a server-initiated request for more information during something like a tool call. In this style, the server waited for the elicitation response and only then sent the tool call response on the original SSE stream. The approach works under one of two conditions: the MCP server is a single process, or it can ensure sticky routing of requests.